**Follow-up messages land in a different trace**

*Our users come back to a Claude Managed Agents session later, and the new activity shows up under another trace. How do I stitch the pieces together in our observability tool?*

Group the spans by the attribute `anthropic.session.id`, and run that grouping across traces instead of within one. A session's OpenTelemetry spans don't have to share a trace. A later request sent from a new root trace, as can happen when a user returns, is one way they get separated. If multiagent orchestration is on, the session can also have several threads. Grouping by `anthropic.session.id` collects the whole session, with every thread included, whichever traces the spans belong to.